**Briefing: reading fields and filtering on them in the Asana API**

*Subject:* field selection, as set out in the asana-api skill's reference in Anthropic's anthropics/claude-tag-plugins repository.

*Compact records.* Asana keys each object by a string `gid`. A compact record contains nothing except `gid`, `name` and `resource_type`, so a caller who wants more names the extra fields in `opt_fields`.

*A user example.* `GET /users/me?opt_fields=name,email,workspaces.name` returns the authenticated user together with their workspaces. `GET /users` also accepts `opt_fields`, though it cannot be called without `workspace`. To fetch one person, `GET /users/{user_gid}` takes `me` or an email address as `user_gid`.

*Task fields.* The key fields to request are `name`, `notes`, `html_notes`, `completed`, `completed_at`, `assignee`, `assignee_status`, `due_on`, `due_at`, `start_on`, `projects`, `memberships` (project plus section), `parent`, `num_subtasks`, `tags`, `custom_fields`, `dependencies`, `dependents`, `followers`, `permalink_url`, `created_at` and `modified_at`.

*Listing.* `GET /tasks`, the endpoint behind the skill's `scripts/asana_tasks.sh`, must be scoped by `project`, `tag`, `section`, or the pair `assignee` and `workspace`. Its optional parameters are `completed_since`, `modified_since` and `opt_fields`.

```
GET /tasks?project=PROJECT_GID&opt_fields=name,completed,due_on
```

*Filtering.* Finer conditions belong to `GET /workspaces/{workspace_gid}/tasks/search`, which is premium only. It filters on `text`, `assignee.any`/`.not`, `projects.any`/`.all`/`.not`, `sections.any`, `tags.any`, `completed`, `due_on` (with `.before`/`.after`), `created_at.*`, `modified_at.*`, `is_subtask` and `custom_fields.{gid}.*`. Ordering uses `sort_ascending` and `sort_by`, whose values are `due_date`, `created_at`, `completed_at`, `modified_at` and `likes`.